`bypassPermissions` is a Claude Agent SDK permission mode that auto-approves tool uses without prompting, apart from the actions that no mode auto-approves. The approval extends to tools you didn't list in `allowed_tools`, so that list doesn't limit what runs. Claude has full system access in this mode. Use it only in controlled environments where you trust all possible operations.

```python
from claude_agent_sdk import ClaudeAgentOptions

options = ClaudeAgentOptions(permission_mode="bypassPermissions")
```